Priya runs the ordering backend for a wholesale bakery, and an assistant built on the Claude Messages API places orders through her `create_order` tool. A few times a day her server throws an order out. One arrived with the quantity as the string `"2"` instead of the integer `2`, and another had no delivery date, although the schema lists that field as required.

A tool's `input_schema` is the JSON Schema describing the input Claude should write. Claude usually follows it, but by default nothing enforces it. Strict tool use is the fix for a backend that rejects Claude's own calls: Priya adds the flag `strict: true` to the tool definition and sets `"additionalProperties": false` on every object in the schema. As of October 2026, input can still miss the schema after a refusal, a cutoff at `max_tokens`, or a capitalization change in an `enum` or `const` string.